**If I push out a required minimum Claude Code version at noon, will it kill everyone's open sessions on old builds?**

No. The managed setting `requiredMinimumVersion`, which defines the oldest Claude Code version your organization permits to start, is checked only at startup. Anyone in the middle of a session keeps working in it.

The effect shows up on the next launch. When the running version is older than your floor, Claude Code exits at startup and tells the user to update through your organization's approved method. The setting requires Claude Code v2.1.163 or later, and it belongs in managed settings; placed in any other file, it is ignored without a warning.